**`X-Disable-Provenance: true`**

This request header keeps a Grafana resource editable in the UI after it is written through the provisioning API. Without it, resources created via that API are flagged as provisioned, and the Grafana UI refuses to edit them. The grafana-api skill in `anthropics/claude-tag-plugins` says to send the header on a provisioning `POST` or `PUT` if humans should be able to edit the result in the UI.

```
POST /api/v1/provisioning/alert-rules
X-Disable-Provenance: true
```